**I was told Compliance Settings can only be read through the Claude API and never changed. Is that so?**

That's mistaken. The Claude API's beta Organization endpoints support both reading and updating an organization's Compliance Settings, using one path with two methods:

```
GET  /v1/organizations/compliance_settings
POST /v1/organizations/compliance_settings
```

Get Compliance Settings is the `GET` request, and it retrieves your organization's settings. Update Compliance Settings is the `POST` request, and it changes them. Neither path includes an ID, and both operations act on your organization's settings.